**Q: I assumed Anthropic's SaaS contract review skill comes with built-in thresholds, like a standard notice window it measures every deal against. Is that how it works?**

No. The saas-msa-review skill, part of the commercial-legal plugin in Anthropic's claude-for-legal repository, tells Claude not to apply hardcoded thresholds. It adds a SaaS-specific overlay of six categories to the standard playbook check: auto-renewal mechanics, price escalation, data portability and exit, uptime and SLA, subprocessors, and service changes and deprecation. For each one, Claude is to list what it found in the contract and compare that to the team's own recorded position in `~/.claude/plugins/config/claude-for-legal/commercial-legal/CLAUDE.md`. The benchmark is whatever your team has written in that file.